**Q: Imports for the OpenTelemetry option classes in the Anthropic Java SDK?**

Two packages are involved. The OpenTelemetry classes `OpenTelemetryOptions`, `OpenTelemetryContentMode` and `OpenTelemetryRequestOptions` live in `com.anthropic.core.opentelemetry`. The general `RequestOptions` class sits one level up, in `com.anthropic.core`.

```java
import com.anthropic.core.RequestOptions;
import com.anthropic.core.opentelemetry.OpenTelemetryContentMode;
import com.anthropic.core.opentelemetry.OpenTelemetryOptions;
import com.anthropic.core.opentelemetry.OpenTelemetryRequestOptions;
```

`OpenTelemetryOptions` configures tracing on the client, and `OpenTelemetryContentMode` supplies values such as `CONTENT` for its content mode. For settings on a single Claude API call, such as a conversation ID, you build an `OpenTelemetryRequestOptions` and pass it inside a `RequestOptions`, so that case needs an import from each package.